**Building a chat UI on top of the Claude API, with Claude calling our tools from code. At what point is there an answer I can show the user?**

Show it when `stop_reason` is `"end_turn"`. In programmatic tool calling, which requires the code execution tool at version `code_execution_20260120` or later, a response paused for your tool has `stop_reason: "tool_use"`. The final one switches to `"end_turn"` and contains two blocks in order: the `code_execution_tool_result` with the script's output, then a `text` block with Claude's answer.

```json
{
  "content": [
    {
      "type": "code_execution_tool_result",
      "tool_use_id": "srvtoolu_abc123",
      "content": {
        "type": "code_execution_result",
        "stdout": "Top 5 customers: ...",
        "stderr": "",
        "return_code": 0,
        "content": []
      }
    },
    {
      "type": "text",
      "text": "I've analyzed the purchase history from last quarter. Your top 5 customers generated $167,500 in total revenue, with Customer C1 leading at $45,000."
    }
  ],
  "stop_reason": "end_turn"
}
```

The `text` block is the part written for the user.